# Questions and answers: the `/remote-control` command in Claude Code

Remote Control makes a Claude Code session on your machine reachable from claude.ai/code or the Claude mobile app. It works on Pro, Max, Ultra, Team, and Enterprise plans but not with API keys, and an Owner has to enable it on Team and Enterprise.

**Do I lose my conversation if I run it in the middle of a CLI session?**
No. `/remote-control`, or `/rc`, starts a Remote Control session that keeps the current conversation history.

**Why did a dialog appear in my CLI session?**
That is the one-time confirmation. **Enable Remote Control** accepts it and connects. Choosing **Never mind** or pressing Esc leaves the session unconnected, and the dialog returns the next time you run the command. The server command `claude remote-control` asks the equivalent question as `Enable Remote Control? (y/n)` and exits without starting if you decline.

**Can I add `--verbose` to the slash command?**
No, that flag is not available with `/remote-control`.

**How do I reach the session from VS Code?**
After it connects, click the **Remote Control** indicator in the prompt box footer, use the URL posted in the conversation, or open the session list at claude.ai/code. The extension shows no QR code.

**Does it work in the Claude Desktop app?**
Yes. Type the command in the prompt box of the Code tab, in a local session or an SSH session. The connected session is listed at claude.ai/code.

**How do I disconnect in VS Code or Desktop?**
Run `/remote-control` once more.